**Sticky routing in server-side fallback**

Sticky routing is a behavior of server-side fallback, the Claude Messages API beta that retries refused requests on another model. After a fallback has happened, later requests in the same conversation can be sent directly to the fallback model for about 1 hour. The purpose is to skip an attempt on the requested model that would probably be declined.